**One drop entry, one reason, one pattern**

When a conversation's first user message differs from the one a `thinking` block was produced under, a model with preserved thinking, such as Claude Fable 5.2, can no longer accept that block as valid. With dropping in effect, the response should carry a single `{"type": "thinking_dropped", ...}` entry whose `reason` is `"prefix_binding_mismatch"`. The Claude API adds a diagnosis header with `pattern=first_message_rewritten`. The third request of the self-test in the Python script `drop_block_probe.py` stages this edit and looks for these signals.